Tomás maintains a pile of small data-cleaning scripts and reaches Claude through his department's Google Cloud project. He wants to spend this afternoon's session on Haiku 5.5 and isn't sure how to ask for it.

In Claude Code on Google Cloud's Agent Platform (formerly Vertex AI), he names the model when he launches the tool. The `--model` flag selects the session's primary model, and he passes it the Haiku 5.5 model ID from his shell:

```bash
claude --model claude-haiku-5-5
```

There is a version requirement: this works on Claude Code v2.1.293 or later, so an older install has to be updated first. After the session opens, Tomás can run `/status` and read the `Model` line, which shows the resolved model.